**What AI agents take on, team by team**

Anthropic's October 30, 2025 article "Building AI agents for financial services" holds that agents, when implemented thoughtfully, do not replace a workforce. They amplify what it can accomplish and let people focus on high-value work that requires their expertise. The article's examples can be sorted by team.

**Design, operations and accounting.** Block and Campfire are named as examples of organizations taking this approach. Designers produce working prototypes from their ideas without coding barriers. Operations staff automate the closing of case tickets. Accountants use natural language to query financial data, and they also perform flux analyses and access audit support.

**Customer service.** Because this area had already proven successful, Anthropic described it as a natural place to start. Agents take over routine requests, balance inquiries and card replacements among them, and respond 24/7. Multilingual virtual assistants were handling hundreds of millions of interactions a year for millions of users across language groups.

**Financial crime detection.** Only about 2% of global financial crime was being caught by financial institutions, the article stated. Agents monitor millions of transactions in real time and around the clock, and people supervise them. Anthropic cited McKinsey's finding that one team member can effectively supervise more than 20 AI agents in financial crime-detection workflows.